**Q: I noticed the claude-quickstarts Cloudflare Worker demo only dedupes webhooks in memory. If a retry lands somewhere else, won't a session end up with two runners?**

The dedupe can miss, but the demo's README says nothing depends on it. The Worker in this self-hosted sandbox demo deduplicates deliveries on the event ID in the isolate's memory, tracking "handled" and "in flight" separately. That is best effort, because Cloudflare may serve a retry from another isolate. Two other properties cover the gap. Claiming a work item is atomic on the server, and a session's runner is get-or-create, so a session that already has a runner gets the existing one.